Microsoft Foundry is an Anthropic-operated provider for Claude Code, selected by setting `CLAUDE_CODE_USE_FOUNDRY`. On Microsoft Foundry, Claude Code lacks all features that require a Claude subscription. It also lacks fast mode, the Advisor (deprecated, turning off starting in January 2027), Channels, the analytics dashboard, server-managed settings, and the `/design-sync` and `/import` commands.